**`access_token`, `token_type`, `expires_in`, and `scope` in billing responses**

These four fields come back from both the `authorization_code` and `refresh_token` grants for a `billing:attribution` connection in Claude Platform OAuth (beta). `access_token` is the connection's access token, and `token_type` is `Bearer`. `expires_in` counts the seconds until the access token expires and never exceeds `3600`. `scope` is always `workspace:inference`, whatever the app requested. A further field, `refresh_token_expires_in`, states the seconds until the `refresh_token` expires and is absent when no refresh token is returned.